**Q: My rule for Zoom API calls is to retry any non-2xx response a few times. That's safe, right?**

Not according to the Zoom plugin for Claude. Its guide "Automatic Skill Chaining: REST API + Webhooks" splits failed REST calls into two groups. Responses with status `429` or any `5xx` status should be retried with jitter, which means adding a random element to the wait between attempts. Business errors in the `4xx` range should not be retried blindly. A blanket retry-everything rule treats those two groups the same way, so the code needs to check the status first. Note that `429` is itself a 4xx code, but the guide names it among the statuses to retry.